Port 4318 is the default for an OpenTelemetry Collector's OTLP/HTTP receiver, but the Claude API needs port 443 over HTTPS to deliver spans. There are two ways to close that gap: reconfigure the Collector to take HTTPS on 443, or place it behind a reverse proxy or load balancer. Whichever you choose, the receiving side also has to accept protobuf encoding. An address that satisfies these conditions can serve as the OTLP/HTTP endpoint for a Claude API OpenTelemetry destination.